The critical path, according to the `close-management` skill in Anthropic's finance plugin, determines the minimum duration of a month-end close. The skill gives a typical path of seven steps, running from cash, accounts payable (AP) and accounts receivable (AR) entries through reconciliations ("recs") to the hard close, when financial statements are finalized:

```
Cash/AP/AR entries → Subledger reconciliations → Balance sheet recs →
  Tax provision → Draft financials → Management review → Hard close
```